**Memory tool return strings are recommendations**

The Claude API memory tool runs client-side, and your implementation must handle every memory command, including `view`, `create`, `str_replace` and `insert`. Anthropic specifies behaviors and return strings for these commands, such as the header `Here's the content of {path} with line numbers:` for a file view, but they are recommended rather than mandatory. Claude reads whatever text your `tool_result` block contains, so your application can send different strings when it needs to.